**Main agent and sub-agents in the Claude Agent SDK**

The main agent is the one that the developer talks to. In the Claude Agent SDK for Python, that conversation happens through `client.query()` on a `ClaudeSDKClient`. Sub-agents are the main agent's workers. They are spawned via the `Task` tool, and they run with isolated context.

```python
async with ClaudeSDKClient(options=options) as client:
    await client.query("Do the thing")  # goes to the main agent
```